**I assume the CSV route is a stripped-down version of the catalog refresh, with no revenue ranking or batches. True?**

No. In the seo-ai-visibility skill of Anthropic's small-business plugin, the CSV path for stores without Shopify or Wix keeps the method of the connected path. Products get the same scoring, which is a pass or fail on title, description, image alt text, and SEO title and description. They get the same revenue ordering, sorted by units sold or revenue over the last 90 days, and the review is split into batches in the same way. The skill's instructions name a single difference: "the owner clicks import." On Shopify or Wix the approved changes apply directly, while on the CSV path the store owner loads the corrected file.